Platform matters as much as model when planning fast mode for a Managed Agents (beta) agent. On the Claude API, both Claude Opus 5 and Claude Opus 5.5 support it. On Claude Models on Google Cloud (Anthropic managed), Claude Opus 5.5 supports it and Claude Opus 5 does not. Messages API requests and other platforms have their own fast mode documentation. Within Managed Agents, the request is made by setting `speed` to `"fast"` in the `model` object.

```typescript
// TypeScript: `model` for client.beta.agents.create
const model = { id: "claude-opus-5-5", speed: "fast" };
```